Biostatistician review, clinical expert review, approval from an IRB (Institutional Review Board) and feedback from the FDA are all still required for a protocol once its sections have been generated. The document is described as a "DRAFT for planning purposes" at that stage. Those conditions are written into the `notes` field of the example for `waypoints/02_protocol_metadata.json`, which appears in the Step 4 file of the clinical trial protocol skill in Anthropic's life-sciences repository on GitHub.